**Acting on a page element found earlier with Claude's browser tools**

The browser tools `read_page` and `find` in the Claude Messages API return element references like "ref_7", and later actions can use such a string to target that element. The reference belongs to the tab it came from. Navigation makes it stale, and so does a major re-render of the page. To use one, the string goes in the `ref` field beside a `type` of `"ref"`:

```json
{ "type": "ref", "ref": "ref_7" }
```

The API's name for this object is `BrowserRefTarget`.